# How to authenticate git in a self-hosted runner's `checkout` hook

A self-hosted environment runs Claude Code cloud sessions on a runner process that you deploy. The feature is in public beta on Team and Enterprise plans. The `checkout` lifecycle hook is an executable in the runner's `--hooks-dir` directory that replaces the built-in clone and fetch, so it needs a way to authenticate git.

1. **Choose a credential source.** Either obtain a clone credential tied to the session's identity, or fall back to the git authentication the host already has, such as an SSH agent, a credential helper, or `.netrc`.
2. **For a per-session credential, verify the token first.** Check `CLAUDE_CODE_SESSION_ACCESS_TOKEN` with a standard JWT library against the JWKS endpoint under `CLAUDE_RUNNER_API_BASE_URL`. Behind a self-hosted Agent Proxy, this step needs a runner that registers directly.
3. **Exchange the identity.** Your credential service issues a short-lived clone credential for the identity in the token's `act` claim. Key it on `act.sub`, and don't require `act.email`.
4. **Leave the wrapper shortcut out.** Wrapper scripts, which the runner starts in place of the Claude Code binary, can read claims like this:

   ```bash
   "$CLAUDE_RUNNER_CLAUDE_BIN" self-hosted-runner decode-token
   ```

   That line doesn't work in `checkout`, because `CLAUDE_RUNNER_CLAUDE_BIN` isn't set there.
5. **Leave the tree at the path you're given.** `CLAUDE_RUNNER_CHECKOUT_PATH` ends in a folder named `<repo-owner>-<repo>`, such as `acme-api`. Repositories in one session never share a folder, even when only letter case separates their names. A session listing `acme/api` and then `Acme/API` gets `acme-api` for the first and `Acme-API-2` for the second, so read the variable instead of deriving the name from the URL.